# How to write path patterns for a Claude Tag block entry (Python)

Sometimes a team needs most of a host but wants one area closed. In the Claude Tag API, a beta for Claude Enterprise organizations only, a Bundle's domain entry can be narrowed with `path_patterns` inside `match`.

**1. Confirm that a whole-host block won't do.** Block the entire host when you can. A block on only some paths or methods is less dependable, since the service might offer the same action through a different path or method. It also makes Agent Proxy, which applies domain entries, decrypt requests to the rest of the host, and some tools can fail as a result.

**2. Write RE2 syntax.** Every item in the list is an RE2 regular expression.

**3. Target the path alone.** The expression is tested against the decoded path, and the query string is not part of the comparison. A pattern aimed at `?section=docs` has nothing to match.

**4. Anchor the start.** Without `^`, a match can occur anywhere in the path:

| Pattern | Matches |
| --- | --- |
| `/docs` | `/docs`, `/docs-old`, `/private/docs/plan` |
| `^/docs/` | Paths under `/docs/`, excluding `/docs` itself |

**5. Send the update.** This Python SDK call narrows an existing block entry. The list replaces the stored list, and omitted fields keep their values.

```python
client = anthropic.Anthropic()

domain = client.beta.organization.claude_tag.bundles.domains.update(
    "apr_01Tk7mWb4XcQ9dF2yLs8Vn3e",
    bundle_id="capp_011CZkZjLP1cWxj5EtMmdgbq",
    match={"path_patterns": ["^/docs/"]},
)
```

After the call, the entry matches `/docs/plan` but leaves `/docs` and `/private/docs/plan` unmatched.